**Putting a list of arguments into a profile or the registry**

Gareth manages a university department's Macs through a configuration profile and its PCs through the Windows registry. He has to pass `--environment` and `production` to the script that fetches tokens for Claude Desktop on 3P, and he isn't sure how to enter a list in either place.

The script is a credential helper, the executable that prints the inference token, and its arguments go in `inferenceCredentialHelperArgs`, a JSON array of strings. In a macOS configuration profile or the Windows registry, that array must be written as a JSON string, as with the other array-typed keys. Gareth therefore stores the following text, brackets and quotes included, as one string value for the key:

```json
["--environment", "production"]
```

Claude Desktop passes each entry to the helper as one argument, in order.